Students on a robotics team ask an agent about their firmware repository from a group chat, and they rarely fit a thought into one message. The developer wonders whether quick follow-ups have to be glued together before sending.

A Claude Managed Agents session takes them as they come. In this TypeScript sketch, `openStream` and `sendMessage` are small helpers that open the session's SSE (Server-Sent Events) stream and send a user message:

```ts
const stream = await openStream(sessionId);
await sendMessage(sessionId, "Summarize the README");
await sendMessage(sessionId, "Actually also check the CONTRIBUTING guide");
await sendMessage(sessionId, "And compare the two");
```

The server queues all three, and the agent processes them in order and responds as one coherent turn. The stream is opened first because it delivers only later events. A message returns a 400 at `budget_reached` or `requires_action`, though async tools usually allow it in the latter.